Worried that a custom summary prompt would narrow what Claude sees, the builder of a chess-coaching app pastes long excerpts of each lesson into that prompt. She also wonders whether the reasoning Claude did about earlier positions is visible when the lesson is condensed.

The excerpts are unnecessary. In on-demand compaction, the Claude API beta (header `compact-2026-09-04`) that returns a summary when a request carries `"compaction": {"type": "summarize"}`, the summarizer reads the entire conversation, including earlier thinking. This holds whether or not the request sets `instructions`, the optional string that replaces the default summarization prompt. She can spend `instructions` on what to retain, such as openings studied and recurring mistakes, and on telling the model not to call tools.

The summarization call gets no special treatment on safety: it runs under the same safeguards as every other request, so it can be declined.